After telling VS Code to launch an older copy of `claude` on his Mac, Arjun sees the chat panel fail with `unknown option` errors.

The cause lies in how the Claude Code VS Code extension uses `claudeCode.claudeProcessWrapper`, the setting that names the executable launching the Claude process. The extension passes its bundled binary path as the first argument, and a `claude` binary earlier than Claude Code v2.1.339 reads that path as a prompt. A binary from v2.1.339 or later can be set directly.

To keep the earlier binary on macOS or Linux, Arjun writes a shell script that drops its first argument and passes the rest to that binary:

```sh
#!/bin/sh
shift
exec /Users/arjun/bin/claude "$@"
```

He makes the script executable and sets `claudeCode.claudeProcessWrapper` to the script's path.